A coding agent on Claude Opus 5.6 tidies its own history: it rewrites old instructions, deletes reminders and trims long turns. It keeps hitting the Claude API's 400 `Invalid signature in thinking block`, raised when edited history is replayed with thinking blocks, the model's earlier reasoning. Claude Opus 5.6, Sonnet 5.6, Fable 5.2 and Mythos 5.2 return it on every account. Fable 5.1, Mythos 5.1, Opus 5.5, Sonnet 5.5 and Haiku 5.5 do so with preserved thinking.

Prevention means an append-only transcript. These mechanisms replace the edits:

- mid-conversation `role: "system"` messages or tool-change messages
- turn-scoped `clear_at` reminders, which are never deleted
- server-side context editing
- summary-only compaction

The developer appends a system message to update instructions, leaves each reminder in place, and removes the code that rewrites earlier turns.